A developer at a travel-booking startup builds an assistant that looks up hotel reviews online. On the company's own servers, every attempt to save the assistant's configuration comes back with a `400` error, and opening a new conversation with it fails the same way.

In self-hosted Claude Managed Agents, the server has `web_tools` settings, and an agent that uses web tools has to fit them. While the two disagree, saving the agent returns `400`, and so does starting a session with it. The error continues until they agree.

The developer should read the last part of the error message, which shows the cause. There are then two routes to a fix: edit the agent so that it fits the server's `web_tools` settings, or edit those settings so that they permit what the agent asks for.